Marta teaches herself in the evenings and has noticed that she forgets tutorials she only reads. She has been writing her own flashcards to test herself, and she also wants something to mark the finish when she is done learning Claude on Google Cloud.

She can get both from "Claude with Google Cloud's Vertex AI" on Claude Academy. The course contains nine quizzes. Eight of them close the eight topic modules, one apiece, with names such as "Quiz on prompt evaluation" and "Quiz on tool use with Claude". The ninth is the final assessment quiz, placed after the last module, "Agents and workflows". The course also offers a completion badge. Marta can take each quiz as she finishes its module and leave the final assessment for the end.